The Mac administrator for a research bureau wants every scientist's Claude Code to open the agency's sign-in, in a way that staff can't undo by editing their own preferences.

Claude Code's managed settings do this for Claude for Government, where Claude Code is in early access and needs version 2.1.336 or later. Values for the same keys in a user's own settings cannot override them. On macOS she has two delivery options and should use one per device.

The first is a file at this path:

```text
/Library/Application Support/ClaudeCode/managed-settings.json
```

The second is a configuration profile that targets the `com.anthropic.claudecode` managed preferences domain. The profile sets the same top-level keys that the file would hold, such as `forceLoginMethod`, `forceLoginGatewayUrl`, and `env`. In the profile, `env` is a dictionary of strings, so a value like the one for `DISABLE_TELEMETRY` is the string `"1"`.